Whatever was emitted during the time a Claude Managed Agents (beta) webhook endpoint was switched off won't be replayed when it returns. The endpoint itself is recoverable, though: once the underlying issue is resolved, it can be turned back on in the Claude Console, except where a new endpoint has taken its place. Recovery works this way for all three auto-disable triggers, namely sustained delivery failures, resolution to a non-public IP address, and a `3xx` redirect.